Amazon Bedrock and Claude Models on Google Cloud (Google managed) are partner-operated platforms, and Anthropic's HIPAA readiness does not cover either of them. HIPAA readiness is the arrangement for processing protected health information (PHI) under Anthropic's Business Associate Agreement (BAA). For these two platforms, consult the platform's own compliance documentation. Third-party integrations form a second exclusion: data that external tools or services connected to your application process is not covered by HIPAA readiness either.